One configuration block in a wedding planner's assistant holds both the address of an outside calendar tool server and the token that unlocks it. While porting the assistant to hosted infrastructure, the developer is about to paste the whole block into the new agent definition.

It needs to be split in two. The block is the Claude Agent SDK's `mcp_servers` setting (`mcpServers` in TypeScript), where MCP servers, the external services that supply tools, are configured and authenticated together. Claude Managed Agents (beta) gives each half its own home. The calendar server is declared on the agent, which is created with `client.beta.agents.create(...)` in Python. The token is provided through a vault, the mechanism for supplying credentials, on the session, which is created with `client.beta.sessions.create(...)`. On Amazon Bedrock, parts of the migration don't apply as written, so Claude Managed Agents for Amazon Bedrock is the place to begin.